**Design note: dividing Claude Code policy across two admin sources**

*Goal.* A platform team owns the highest-priority managed source for Claude Code, and a device team owns a lower one. Both should contribute policy, which calls for `managedSourcesBehavior` set to `"merge"` (Claude Code v2.1.242 or later).

*Precondition.* Merging adds a lower source's entries, such as `permissions.allow` rules, to the policy. We proceed only on machines where developers can neither create nor edit an MDM policy or a managed settings file.

*Where the switch lives.* The platform team's source carries it:

```json
{
  "managedSourcesBehavior": "merge"
}
```

Claude Code reads this key from the source it would select under the default `"first-wins"` mode, or from a higher-ranked source that sets it. Machines that receive no server-managed settings get the key in their MDM profile too.

*What the device team may own.* MCP servers in `managedMcpServers` suit shared ownership, because server names from every source are combined. The teams should agree on names, since a duplicate resolves to the higher source's whole entry. Variables in `env` also work from either side. They merge per variable across admin sources under both `"first-wins"` and `"merge"`, so they don't depend on the switch.

*What must stay in the selected source.* Some keys are read only from the source that `"first-wins"` would select, and a lower value is ignored even when that source is silent. Examples are the helper keys `apiKeyHelper`, `awsAuthRefresh`, `awsCredentialExport`, `gcpAuthRefresh`, `otelHeadersHelper`, `proxyAuthHelper`, `policyHelper` and `customHeadersHelper`, along with `parentSettingsBehavior`, `modelPicker` and `permissions.defaultMode`. For `customHeadersHelper`, an exception applies to a command set in the same source as `forceLoginGatewayUrl`.